A technical writer in Osaka is preparing a recap of Anthropic's developer event in Tokyo for colleagues who are more comfortable in Japanese than in English. They ask her whether they could have followed the talks.

At Code w/ Claude 2026 Tokyo, sessions ran primarily in English, and some were given in Japanese. The agenda marked the Japanese ones with "presented in Japanese", for example "The last mile is the spec" by Hitoshi Tsuyuki and Sumiki Hori of Tsukumo Labs Inc., and "Code less, query more with sub-agents and data" by Kenta Yamamoto of primeNumber Inc. Live simultaneous interpretation was available in both directions throughout the event, so it covered English into Japanese and Japanese into English. Office hours were held in English.